**Got a client ID and secret from an MCP server's developer portal. What's the `claude mcp add` command, and where does the secret go?**

Pass the ID on the command line and let Claude Code prompt you for the secret:

```bash
claude mcp add --transport http \
  --client-id your-client-id --client-secret --callback-port 8080 \
  my-server https://mcp.example.com/mcp
```

`--client-id` carries your OAuth app's client ID. `--client-secret` appears with no value after it, because the flag makes Claude Code ask for the secret with masked input. If you registered a redirect URI, `--callback-port` should be the port in that URI. These OAuth flags apply only to MCP servers on the HTTP and SSE transports. Afterward, run `/mcp` in Claude Code to complete the browser login.